Setting aside working time for a deadline can be done by replying beneath the Monday post where Claude listed that deadline and asking for the time to be blocked. Claude then adds an event to the user's calendar, something it never does without a request. In a Claude Tag direct message, this depends on the user having their calendar connector on their Claude account.